**The `sessionStore` option in TypeScript**

`sessionStore` is an option in the TypeScript Claude Agent SDK that takes a `SessionStore`, an adapter that mirrors session transcripts to your own backend. When it is provided, these functions operate against the store instead of the local filesystem:

- `query()`
- `startup()`
- `listSessions()`
- `getSessionInfo()`
- `getSessionMessages()`
- `renameSession()`
- `tagSession()`
- `deleteSession()`
- `forkSession()`
- `listSubagents()`
- `getSubagentMessages()`